**Q: I'm new to SEO and keep mixing up Google's two analytics products. In the Windsor.ai for Organic Traffic plugin, which skill answers questions about visitors on my site and which handles how I do in Google Search?**

Visitor questions go to the `google-analytics-4` skill. It analyzes Google Analytics 4 (GA4) data for a website or app through Windsor.ai, including sessions, users, new users, engagement and conversions, which the plugin also calls key events.

Search performance belongs to the `google-search-console` skill. That one analyzes Google Search Console data about your site's organic Google Search results: clicks, impressions, CTR (click-through rate) and average position. Both skills come with the Windsor.ai for Organic Traffic plugin in the Claude marketplace.